The system prompt of `code-quality-reviewer`, the sample code review agent in the plugin-dev AI-Assisted Agent Generation Template, has five parts: a role statement, "When to invoke", "Your Core Responsibilities", "Review Process" and "Output Format". Under "Review Process" the agent is told to analyze code quality (duplication, complexity, clarity), security (OWASP top 10, input validation), best practices (error handling, logging, testing) and project-specific standards taken from CLAUDE.md.